# SSH remote sessions on hosts where SFTP is unavailable

In an SSH remote session, Claude Desktop connects to another machine, the host, and runs a remote server and the Claude Code engine there. Several features rely on SFTP, the file transfer service of an SSH server. A Linux or macOS host where SFTP is disabled or broken can still run a session, with fewer features.

Setup fails unless both sides meet these minimums. The device needs Claude Desktop 3.1623.0 or later and has to connect with the OpenSSH client, because the app's built-in SSH client needs SFTP. The host needs a POSIX shell with `sh` and the standard Unix tools, a Base64 decoder (`base64` or `openssl`), and a SHA-256 tool (`sha256sum`, `shasum`, or `openssl`).

Such a session has no image or document previews, no file attachments, no Changes pane, and none of the plugins that Claude Desktop copies from the device. Downloads work only for text files up to 1 MiB. For other files, the download option is missing or ends in `Couldn't download <name>`.

The user learns about this from a notice such as "Image and document previews, file attachments, the Changes pane, and your computer's plugins are off." Its second sentence indicates which fix applies. Once the problem is fixed, the user quits Claude Desktop, reopens it, and starts a new session.

Windows devices can lose these features late. From Claude Desktop 4.23118.0, some connections from Windows devices don't use the host's SFTP service for them. On those connections, the features can go on working for up to seven days after SFTP is turned off or stops working, and longer if the connection stays open.